Support engineers at a logistics company want to hand small bug fixes to Claude from Slack. Dolores, the team lead, assumes she must rebuild the dependency installs and environment variables somewhere new, since she already set them up for the coding work her team starts in the browser.

Claude Tag makes that unnecessary. The sessions that Claude starts from Slack through Claude Tag run in the same cloud environments as other Claude Code cloud sessions, such as those started at claude.ai/code, from the Desktop app, or with `claude --cloud`. A cloud environment holds network access, environment variables, network secrets, and a setup script that runs before Claude starts working. Dolores chooses her existing environment as the one the Claude Tag channel uses.

Cloud sessions are available on Pro, Max, Ultra, and Team plans, and for Enterprise users with a seat that includes Claude Code.